The activity type `claude_organization_settings_updated` logs a setting change that someone saves in a Claude organization. In the Claude Compliance API Activity Feed, an admin's change to the retention policy shows up in it as a `data_retention_periods` update. Default values that Anthropic changes are a different matter, because the feed records nothing for them. The Get effective organization settings endpoint returns a setting's current value.